A ticketing integration for a Claude Enterprise organization might store the ID of a member's request for a higher spend limit and later need to know whether it is `pending`, `approved`, or `denied`. Listing every request is unnecessary, since a single one can be fetched by ID with an Enterprise Admin API key scoped to `read:spend_limits`. The Enterprise-only Spend Limits API offers `GET /v1/organizations/spend_limit_increase_requests/{id}` for this, and the Python SDK wraps it as `retrieve`:

```python
import anthropic

client = anthropic.Anthropic()
request = client.beta.organization.spend_limits.increase_requests.retrieve(
    "slir_01AbCdEfGhIjKlMnOpQrSt"
)
print(f"status: {request.status}")
```